A history teacher wants her students to hear a short spoken recap of each unit on the bus ride home. She has no microphone and no wish to record her own voice, and she would like each recap to look finished, with artwork, and to end up on Spotify.

Save to Spotify, a plugin listed in the Claude plugin marketplace on claude.com, matches that request. According to its listing, it creates polished audio episodes with TTS narration. TTS stands for text-to-speech, so the spoken track is generated from written text and nobody has to record it. The episodes also come with rich timelines and cover images.

The last step is delivery: the plugin saves the episodes to Spotify via the save-to-spotify CLI, a command-line interface. The teacher can find the plugin at https://claude.com/marketplace/plugins/save-to-spotify, where the listing also links to the plugin's source.